**Which plans include Claude Code's session overview**

Users on Pro, Max, Team, Enterprise, and Claude API plans have access to a Claude Code feature for running sessions in parallel and monitoring them from a single command-line screen. As announced on May 11, 2026, that access comes with research preview status. Anthropic's name for the feature is agent view.